**Does `cat` count as reading a file before an edit in Claude Code?**

Yes, under some conditions. The Edit tool's read-before-edit check looks for Claude to have read a file in the current conversation, and viewing it with certain Bash commands lets Claude edit without a separate call to the Read tool. The qualifying commands are `cat`, `nl`, `bat`, `batcat`, `head`, `tail`, `sed -n 'X,Yp'`, `grep`, `egrep`, `fgrep`, and `rg`. Each must run on one file, with no pipes or redirects, so `cat notes.txt` qualifies and `cat notes.txt | grep TODO` does not. The command also has to print some of the file's text. When it prints none, as with a search that matches nothing, the read-before-edit check still applies.